**My script relies on an error to catch bad workspace IDs. Will the Usage and Cost Analytics API still reject them?**

It won't. Returning an error for an unknown API key ID or workspace ID was the behavior of the legacy Usage and Cost API. In the Usage and Cost Analytics API (beta), an unrecognized value in those filters simply matches nothing. A misspelled model name in `models[]` is treated the same way.

A typo can therefore look like an absence of usage. When results seem thin, confirm your IDs with the List API Keys and List Workspaces endpoints or in the Claude Console, and recheck the model names.

Mind the size cap as well: each filter list accepts up to 100 values.